**I assumed the UI5 plugin for Claude was basically a docs lookup for SAPUI5 and OpenUI5. Is that all it does?**

API documentation access is only one of its four jobs. According to its Claude marketplace listing, the UI5 plugin, which serves SAPUI5 / OpenUI5 development, also creates UI5 projects and validates them, runs the UI5 linter (the tool that checks UI5 code for problems), and retrieves development guidelines and best practices for UI5 development. With the plugin, Claude or a coding agent can set up a SAPUI5 or OpenUI5 project, consult the API documentation, pull in the recommended guidelines, and then lint and validate the project. The listing is at claude.com/marketplace/plugins/ui5.